The studio lead for a fantasy game wants a slide showing how much quicker the tavern characters now reply. Their dialogue comes from the Claude API, and the developer has one timed pass of the old setup and one of the new.

A before-and-after latency result should state how many tasks and how many runs stand behind it. Here the developer writes the two timings, then adds the number of dialogue scenes used and the words "one run, indicative only". A single run is indicative because latency varies with traffic load and time of day, and one pass cannot show the noise. To make the slide firmer, the developer runs the current setup twice on the project's quality eval, treats the gap between those runs as noise, and updates the task and run counts beside the figures.